Six product teams at a home-security company each run their own job to dry-run plugin collections for Claude Enterprise. Some check GitHub URLs, others upload zips, and every team believed it had a separate allowance. The Plugins API counts them together: `validate_repository` and `validate_archive` share a limit of 10 validations a minute per organization, and each validation also counts as a read. A common queue that stays within 10 a minute suits this setup.

The queue's workers also need patience. One validation may take up to 120 seconds, so the HTTP client's timeout belongs well above 120 seconds. When the work does not finish in that time, the report carries `manifest_error_code: "marketplace_validate_deadline_exceeded"`. A worker that reads `manifest_error_code` can tell this outcome apart from a fault found in a plugin.